After a long discussion about a garden's soil, shade, and budget, a landscape-design app offers two buttons: "formal layout" and "wildflower meadow." The homeowner wants to explore both side by side, each continuing from everything said so far.

In message threads, a Claude API beta (header `message-threads-2026-08-12`) that stores the conversation on the server, each response `id` can be continued only once. The SDK helper's fork method gives the app a second branch:

- Python, TypeScript, Java: `thread.fork()`
- C#, Go: `thread.Fork()`
- PHP: `$thread->fork()`
- Ruby: `thread.fork`

Forking duplicates the conversation, the fields, and the request options, and makes no request at that moment. On the fork's first turn, the whole conversation goes up in a new create request, the kind that starts a thread. From then on the two threads are independent, so the meadow discussion never appears in the formal one.